Grace, a research nurse helping to write a diabetes trial protocol, worries about patients who come off the study drug early but stay enrolled. Later health problems in those patients could go unrecorded. The NIH/FDA clinical trial protocol template in Anthropic's anthropics/healthcare repository addresses this in Section 7.1, Discontinuation of Study Intervention. Authors are asked to describe the efforts that will be made to continue follow-up of participants who discontinue the study intervention (the drug, biologic or device being tested) but remain in the study, especially for safety and efficacy endpoints where applicable. The template states that reasonable efforts must be made to undertake protocol-specified safety follow-up procedures to capture adverse events (AE), serious adverse events (SAE) and unanticipated problems (UPs). Grace writes the team's planned follow-up efforts for these patients under 7.1.